**A limit of progress updates: no verbatim content**

Progress updates, the beta `thinking` blocks in which Claude API models such as Claude Fable 5.2 describe their work between tool calls, return a summary of Claude's note and not its literal wording. That makes them the wrong channel for code or any other text that must appear exactly as written during a turn. For such content, the application should give Claude a tool that sends the user a message.